`claude-opus-4-5` is a deprecated value of the `model` parameter in the Claude Messages API. It will reach end-of-life on January 22, 2027, and the recommended migration target is `claude-opus-5-5`. The identifier `claude-opus-4-5-20251101` carries the same deprecation notice, with the same date and the same replacement. A request body that names the replacement model looks like this:

```json
{
  "model": "claude-opus-5-5",
  "max_tokens": 1024,
  "messages": [{"role": "user", "content": "Hello, Claude"}]
}
```